Use cases that are mission critical, and that run from deterministic at one end to fully agentic at the other, are what Celigo says its automation platform is built for, along with limitless scale. The platform it characterizes this way, in its Claude marketplace listing, is integrator.io, which Celigo calls an intelligent automation platform.